When choosing a default quality for `attachVideo()` in the Zoom Video SDK for Web, the Zoom plugin for Claude points to the middle of the five available levels. It sits above the 90P thumbnail and 180P low-quality settings and below 720P HD and 1080P Full HD. The plugin's video-rendering guide annotates this level as "Standard (recommended default)", and its name is `VideoQuality.Video_360P`.

```typescript
VideoQuality.Video_360P  // 2 - Standard (recommended default)
```